An application with its own retry layer may not want the Claude SDK repeating calls as well. Left at the default, the SDK retries a failed request up to two times, so one call can become three attempts. A value of `0` on the client disables that. The setting is `max_retries`; Rust writes it `.max_retries()`, Go `option.WithMaxRetries()`, C# `MaxRetries`, Java `.maxRetries()`, and both PHP and TypeScript `maxRetries`.